To let MCP (Model Context Protocol) clients fetch documents by address, a server can publish them under a URI template such as `file://documents/{name}`, where `{name}` stands for the document being requested. Anthropic's mcp-builder skill, in the anthropics/skills repository, demonstrates this in its Node/TypeScript guide for projects already on v1 of `@modelcontextprotocol/sdk`. The template goes in the `uri` field beside `name`, `description` and `mimeType`, and that object is passed with an async URI handler to `server.registerResource()`.

```typescript
// config object passed to server.registerResource()
{
  uri: "file://documents/{name}",
  name: "Document Resource",
  description: "Access documents by name",
  mimeType: "text/plain"
}
```